**Where does the system prompt go when a Claude API agent is a Markdown file?** *I also can't find a field that says "this is an agent."*

With `ant apply` (`ant` CLI 1.30.0 or later), the system prompt is the Markdown body, and the frontmatter above it holds the agent's configuration. Save this as `agents/summarizer.md`:

```markdown
---
name: Summarizer
model: claude-opus-5-6
---

You are a helpful assistant that writes concise summaries.
```

Then apply it:

```bash
ant apply agents/summarizer.md
```

This file has no field naming its kind because `ant apply` infers the kind from the path. Here the `agents/` directory marks it as an agent. In an interactive terminal, the command shows a plan and creates the agent once you approve.